**Token validation on an MCP server**

Token validation is the step that a Model Context Protocol (MCP) server using OAuth authorization over HTTP performs before it processes a request. The server is an OAuth resource server, so it validates access tokens and doesn't issue them. It confirms that the access token is valid, and it also checks that the token was issued for this particular server. When the token is invalid or has expired, the server answers with a `401` response.